**A skill or command is absent from the `/` menu in Claude Code**

When a skill or custom command is missing from Claude Code's `/` menu and Claude can't invoke it either, one possible cause is a refused name. If the name the item goes by, such as its directory name or a command file's name or subfolder, holds a disallowed character or exceeds 256 characters, Claude Code skips loading it. You can recognize this case in the debug log, where the item's line reads `<name> is not offered`.